**Five default branches for the lawyer to choose from**

Draft the X, escalate, get more facts, watch and wait, or something else: these five options are the defaults offered after a quick legal triage, and the choice among them rests with the lawyer. They are meant to be adjusted to fit the result just delivered. Together they form the next-steps decision tree defined in `## Outputs` of the product-legal plugin's CLAUDE.md, which Claude is told to place at the end of its response by the `is-this-a-problem` skill in Anthropic's claude-for-legal GitHub repository.